A `400` from an LLM gateway that rejects the `context-1m-2025-08-07` value in the `anthropic-beta` header has two possible outcomes in Claude Desktop, and the error message decides which. If the message contains `context-1m-2025-08-07`, the session sends the request again without the value and assumes a 200K-token window. If the message has only the gateway's own text, such as `upstream rejected the request`, the session doesn't remove the value, and the user's first message fails.